Ninety days is how long an AI quick win lasts at a portfolio company when nobody inside the company owns it, in the view of one Anthropic skill. It follows that a project which no member of the management team wants gets the label Wait rather than Go, however many dollars it promises. The skill that gives Claude this instruction, and that treats ownership as the real gate, is ai-readiness (Portfolio AI Readiness), part of the private-equity plugin in Anthropic's financial-services repository on GitHub.